A release checklist at an auto parts lookup company has a blocked item: "continue once Anthropic says yes." The company applied to give repair chains customer-controlled storage for retained Claude prompts and responses on Amazon Bedrock, and the developer wants a signal that a script can read.

For an Enterprise Frontier Safeguards (EFS) platform application, approval shows as the status `eligible` from this command:

```bash
aws bedrock get-trusted-access-program \
  --program-identifier anthropic-efs-platform \
  --region us-east-1
```

After that status appears, the company turns off EFS (`anthropic-efs`) and Enterprise Data Controls (`anthropic-edc`) for the account, a step that could end the account's zero data retention. Then it enrolls the account in the platform program:

```bash
aws bedrock put-trusted-access-program-account-enrollment \
  --program-identifier anthropic-efs-platform \
  --opt-in enabled \
  --region us-east-1
```